A QA tester left the trip-planning app open in a tab while a developer rebuilt everything behind it. Now sending a message is forbidden, and so is pressing stop.

The road trip planner quickstart (anthropics/claude-quickstarts) keeps one Claude Managed Agents session per browser in the cookie `roadtrip_planner_session_id`. A 403 from the stream, the chat, or the stop button means the cookie names a session that this app's planner did not create, or one that was archived. Reloading the page fixes it, because `/api/session` issues a fresh session.

After reloading, she finds an empty trip where her conversation used to be. The quickstart lists this as expected after a teardown: her cookie pointed at an archived session, archived sessions cannot take another message, and so a new one was created.